**Can I vault a Slack incoming-webhook URL?**

*I'd like my Claude Managed Agents agent to post to Slack. I planned to save the webhook URL as an environment variable in a vault and have the agent curl it.*

That plan won't work. A vault's `environment_variable` credential shows up in the sandbox as an opaque placeholder, and the real value is substituted as the request leaves. Substitution covers request headers and body only. A secret embedded in the URL path is never substituted, and a Slack incoming-webhook URL carries its secret in the path. The same limit applies to every path-secret endpoint. Switch to header-based auth: for Slack, vault a bot token and send it in the `Authorization` header when calling `chat.postMessage`.